The Mastodon Posts Skills - Automations.app plugin appears in the Claude marketplace with the developer tier "Verified". In the marketplace, Verified plugins are those that come from developers whose identity Anthropic has verified. The developer in this case is Automations.app, which made this collection of 12 Mastodon Agent Skills.